**Q: Hi! I'd love a live view of tokens and cost while my team works in Claude Code and Cowork, ideally with info about which host it came from. Does something stream that, and where does the data land?**

Yes. Look at Claude Code monitoring and at Cowork's OpenTelemetry logging. Both stream telemetry one event at a time while the activity is happening, and the events include token, cost, and host metadata.

The destination is a collector, the service that receives the stream, and you run it yourself. Plan on operating that piece.

This push model differs from the Claude Compliance API, which hands back retained per-session transcripts from Anthropic when you request them. If you later want the content of those sessions rather than live telemetry, Anthropic recommends the Compliance API for it.